On Monday morning Kenji's director asks a broad question: how are all the partners doing? Kenji manages the partner network for a cybersecurity training company, and a report on any single partner won't answer it. He needs the whole group in one view.

EULER for Partner Managers, a plugin in the Claude marketplace, includes the `portfolio-pulse` skill for that view. The listing says it uses EULER MCP tools to generate a one-screen pulse of a customer's entire partner portfolio, meaning a short overview of all the partners at once. It shows totals, top performers, who needs attention, and coverage gaps.

Those four parts give Kenji his answer: the overall numbers, the strongest partners, the ones that need attention, and the places where coverage is missing. The plugin's skills are meant for partner-relationship managers at customer-admin scope.